**Asking `/schedule` about run history**

In Claude Code v2.1.227 or later, the `/schedule` CLI command accepts plain-language questions about the past runs of a cloud scheduled task (formerly a routine; the feature is in research preview). For example:

```
/schedule why did my nightly review do nothing this morning?
```

Claude answers by listing the task's recent runs, each with its status and a link that opens the run on the web. It also reads a run's log and explains what happened, covering tool errors, permission denials and the final result.